**Q: Is the Healthy/Failing label on a Claude OpenTelemetry destination an average over some window? And where's the actual error text?**

It isn't an average. In the Claude Console's **Delivery** column, both labels report a single event, the most recent delivery of spans to that destination. **Healthy** means it succeeded, and **Failing** means it failed. Hover over **Failing** to read the error.

Because the label follows the last delivery, it can be stale. After you enable a destination that was disabled, the column can go on showing **Failing** with the earlier error until another delivery takes place. The state can also run up to a minute behind, so generate some traffic in a covered workspace and wait briefly before concluding that your fix didn't work.